A code-audit service caches a large repository as the prompt for each review. Its engineers wrote their own logic that resends a declined review to a second Claude model, and they worry about being charged to cache the repository again.

Fallback credit addresses this. On the Claude API, a declined request is a refusal, a response with `stop_reason` set to `refusal`. A developer who writes their own retry on another model can use fallback credit to avoid paying for a second cache write, the charge for putting the prompt in the cache. The developer has to redeem the credit, so redemption is part of the retry code the team maintains.

One setting changes the picture. With Resumable Messages turned on, a refusal can return a token to resume on another model, and that token replaces the fallback credit token. The retry code should match whichever configuration the service runs.